**Having Anthropic serve git for github.com repositories**

For repositories hosted on github.com, the operator of a Claude Code self-hosted environment (public beta, Team and Enterprise plans) can ask Anthropic to serve git for a runner's sessions. The runner's `github.com` git traffic is then routed through `api.anthropic.com`, and the host needs Git 2.32 or newer. There are two ways to request it: set `CLAUDE_RUNNER_USE_GIT_PROXY=1`, or start the runner with this flag:

```
--use-anthropic-git-proxy
```